**An instruction that should expire after the current step**

A data agent has just received a query result with duplicate rows and should be told to deduplicate now, without that instruction governing the rest of the session. The Claude API handles this with a turn-scoped system message, a `role: "system"` entry that carries `clear_at` with the value `"next_user_message"`.

```json
{"role": "system", "clear_at": "next_user_message", "content": "Remove duplicate rows from this result first."}
```

This is a beta feature, enabled by `mid-conversation-system-clear-at-2026-08-21`. Agents running on Sonnet 5.5 should send such reminders selectively: attaching one to each tool result is to be avoided whatever shape the reminder has.